**Q: All our review guidance lives in a skill that `REVIEW.md` includes, so I put "report at most five Nits" there as well. An included skill is treated just like `REVIEW.md`, right?**

Not for that instruction. Claude Code's Code Review doesn't accept an included skill's text as the reason to exclude a finding or to cap Nits. Write exclusions and Nit caps in `REVIEW.md` itself, or in a file beside it at the repository root that `REVIEW.md` includes:

```markdown
# Review instructions

Report at most five Nits per review.

@.claude/skills/api-review/SKILL.md
```

Here the cap sits in the root file and the skill supplies other guidance. Merge this into a protected default branch, where Code Review honors exclusions and caps. `@` includes work only when `REVIEW.md` is read from a protected branch.